**Q: I've wired up plenty of integrations. Am I right that the LetsBot connector lets Claude add and edit contacts as well as look them up?**

Yes. The connector for LetsBot, a WhatsApp Business management platform, includes both reading and editing tools for contacts. For lookups it has `get_contacts` and `get_contact`, and for changes it has `create_contact` and `update_contact`. Two more reading tools cover chats and unread activity: `get_my_chats` and `get_unread_contacts`. That makes six tools in this group, four whose names begin with `get_` and two that write contact data. According to the Claude marketplace listing, everything is scoped to your own LetsBot account via OAuth.